The Instagram plugin, listed in the Claude marketplace, lets a user answer Instagram DMs (direct messages) and comments from inside Claude. After signing in with Instagram, the user can see their conversations and comments. Replies are subject to approval: the user sends the ones they have approved.